**Q: I run our Claude apps gateway, and the logs used to fill up with warnings whenever the database went down. Did anything improve there?**

Claude Code 2.1.334 improved the Claude apps gateway's logs in three ways. When Postgres or an upstream is down, the gateway writes fewer warnings. A client that disconnects before the reply starts no longer produces a warning at all. And the audit rows for some refused requests now include the model. That last change covers some refused requests, not all of them, so you shouldn't expect the model in every refusal's audit row.